**How Pro users got Opus 4.5 in Claude Code**

Pro subscribers reached the model in two steps. First, as of Claude Code 2.0.51, they could buy extra usage to get access; later, with 2.0.58, access became part of the subscription itself. The model in question was Opus 4.5, which 2.0.51 had added alongside updated usage limits for Claude Code users and the introduction of Claude Code for Desktop, available at https://claude.com/download.